**Reviewing a colleague's integration, I found the string `analytics-usage-cost-2026-08-24`. What is it for?**

That string is the beta header for Usage and Cost Analytics API reports that include chat and session tags. Those tags label work outside claude.ai projects, meaning chats, Claude Code sessions, and Cowork sessions, so that a report can count it together with project work under a tag such as `cost_code`. The feature's status is beta, and the reports are available to eligible Claude Enterprise organizations. If you are comparing your colleague's value against the correct one, it should match `analytics-usage-cost-2026-08-24` character for character.